# Worked example: one shared client, a different API key per call

A reporting service builds a single Claude API client at startup. For certain jobs it sends a second key, `other_key`, on just that call. Under API version `2023-06-01` it did this by setting `X-Api-Key` on the request, which overwrote the client's key.

That approach stops working with the SDK releases for API version `2026-10-21`. Those SDKs put the client's key in `Authorization: Bearer <key>`, so a per-request `X-Api-Key` no longer overwrites anything. In Python, TypeScript, Go, and PHP the request now carries both keys. Code in these SDKs, and in Ruby, that set or removed `X-Api-Key` on a single request has to be revised.

**Python (`anthropic` 2.0.0).** Override the header that now holds the key:

```python
# Sends both keys
extra_headers={"X-Api-Key": other_key}

# Sends other_key in place of the client's key
extra_headers={"Authorization": f"Bearer {other_key}"}
```

The same logic covers omission. `extra_headers={"X-Api-Key": omit}` no longer keeps the key off a request, and `extra_headers={"Authorization": omit}` does.

**TypeScript (`@anthropic-ai/sdk` v1).** In the request's options, change the header name and add the `Bearer ` prefix:

```typescript
// Sends both keys
headers: { "X-Api-Key": otherKey }

// Sends otherKey in place of the client's key
headers: { Authorization: `Bearer ${otherKey}` }
```

**Go.** No header needs to be built by hand, because a request option exists for the job:

```go
// Sends both keys
client.Messages.New(ctx, params, option.WithHeader("X-Api-Key", otherKey))

// Sends otherKey in place of the client's key
client.Messages.New(ctx, params, option.WithAPIKey(otherKey))
```

To strip the key from a Go request, replace `option.WithHeaderDel("X-Api-Key")` with `option.WithHeaderDel("Authorization")`.